Enterprise-managed authorization (EMA) lets a Claude Enterprise organization provision connector access centrally through its identity provider (IdP), replacing the step where each member connects their own account. Once a connector is enabled, everyone in scope gets it automatically on their first login, with permissions inherited from their existing IdP groups and roles. EMA is available only for connectors whose provider has built support for it. Other connectors still go through the member gate, where the member connects personally.